Organization-wide access is the reason one kind of Asana credential should stay out of a Claude Tag setup. A token with that breadth is what an Asana service account provides, so, following Asana's guidance, admins should avoid service account tokens when connecting Asana to Claude Tag. A personal access token from a dedicated seat for Claude is the credential to enter in the Asana connector.